`user.interrupt` belongs to the settle events, the short list that a Claude Managed Agents session accepts at its budget cap, yet acceptance is all it gets when every thread is paused there. This TypeScript SDK call is accepted in that state and changes nothing:

```ts
await client.beta.sessions.events.send(sessionId, {
  events: [{ type: 'user.interrupt' }],
});
```

The platform ignores the event and never persists it, so the event list shows no trace of it. Raising or removing the budget is how the session continues.